**Worked example: one approval traced through a Claude Code channel**

This trace follows a message through `webhook.ts`, a TypeScript channel (an MCP server that pushes events into a Claude Code session) with permission relay. Channels are in research preview, and Team and Enterprise organizations must enable them explicitly. The session is in manual mode, and `curl -N localhost:8788/events` is showing outbound messages.

1. You send a request:

```bash
curl -d "list the files in this directory" -H "X-Sender: dev" localhost:8788
```

The inbound handler checks the sender first. It then tests the body against `/^\s*(y|yes|n|no)\s+([a-km-z]{5})\s*$/i`. There is no match, so the text goes to Claude as `notifications/claude/channel` with `content` and `meta`.

2. Claude calls `reply`, a tool whose string parameters `chat_id` and `text` are both required, and a permission dialog opens.

3. Claude Code, not Claude, calls the server's `notifications/claude/channel/permission_request` handler with `request_id`, `tool_name`, `description` and `input_preview`. Suppose the ID is `abcde`. The stream shows the request, ending with `Reply "yes abcde" or "no abcde"`.

4. You approve:

```bash
curl -d "yes abcde" -H "X-Sender: dev" localhost:8788
```

The regex now matches, and with `m` holding the match the server emits a verdict in place of a chat event:

```ts
await mcp.notification({
  method: 'notifications/claude/channel/permission',
  params: {
    request_id: m[2].toLowerCase(),
    behavior: m[1].toLowerCase().startsWith('y') ? 'allow' : 'deny',
  },
})
```

5. The local dialog closes and `reply` runs. Its `CallToolRequestSchema` handler sends the text out and returns `{ content: [{ type: 'text', text: 'sent' }] }`. A call naming any other tool would throw an error. Claude's answer appears in the stream.